The Messages API is the Claude API interface behind Claude's integration with Apple's Foundation Models framework. A Swift app uses the Claude for Foundation Models package, which lets Apple's `LanguageModelSession` drive Claude, and the package's requests run on the Messages API. The status of this integration is beta for all models. It targets the server-side language model API that Apple introduced in the OS 27 betas (iOS 27, macOS 27, visionOS 27 and watchOS 27), and its APIs might change during the beta.